The Clinical Trial Initialization Skill in Anthropic's anthropics/healthcare repository caps clarifying questions at a maximum of 3-5 focused questions. Its guidelines direct Claude to concentrate on "the WHAT and HOW of the intervention, not detailed study design." Claude is told to ask only if a question is needed for protocol clarity, to skip it if the answer can be reasonably inferred, and to leave out information that later steps will gather, such as specific endpoints or sample sizes.